A tool choice of `none` on the Claude API uses 0 additional system prompt tokens when the request provides no `tools`. The absence of tools is the condition that matters. The per-model counts for the tool use system prompt, which the API adds automatically to enable tool use, assume that at least one tool is provided. With a tool present, `none` takes the same count as `auto`, such as 286 tokens on Claude Opus 5.